**I'm new to customer-managed keys. I passed `external_key_id` while creating a Workspace on the Claude API and got a 400 saying the key failed validation. What happened?**

Anthropic validated the External Key, the key did not pass, and the request was refused. The Create Workspace endpoint (`POST /v1/organizations/workspaces`) reports this as HTTP 400 with `external_key_validation_failed` in `error.details.error_code`. The `external_key_id` field names the customer-managed encryption key (CMEK) configuration that would encrypt the Workspace's stored data.

Check the error message first, because it gives the reason if there is one. A reason isn't guaranteed. On Claude Platform on AWS, the key is validated against the Workspace when it is attached, so a key-policy problem is reported as an error on that request.